A finance analyst at a game studio built a small dashboard of developer spend, and a new hire shows up in it with a blank name and a blank email. He suspects his script is dropping fields.

The script is fine. His data comes from the Claude apps gateway's `GET /v1/organizations/spend_limits/effective` endpoint, where `actor.name` and `actor.email_address` stay `null` until that person sends their first inference request through the gateway. The gateway keeps no user directory, so it has nowhere to look a person up. It records the last-seen values from each user's own session JWT, the token that represents their sign-in.

His dashboard should accept `null` in both fields and can fall back to `user_id`, which holds the person's OIDC `sub`. After the new hire's first inference request, the gateway has last-seen values to report.